Priya maintains a web framework where Renovate opens dependency updates every night. She no longer wants Claude pushing fixes to those automated pull requests and would like her team to handle them by hand.

That work comes from PR Steward, which pushes commits to pull requests for a Claude organization and acts for the bots that a repository lists. To keep it from starting on Renovate's pull requests, Priya edits `.claude/skills/steward/SKILL.md` on the default branch and deletes `"bot:renovate"` from the `bot_authors` list:

```yaml
# before
steward:
  bot_authors: ["bot:renovate", "bot:github-actions"]
# after
steward:
  bot_authors: ["bot:github-actions"]
```

The edit can take up to five minutes to apply, and it affects only new starts. PR Steward keeps working on any pull request that already carries the `claude-pr-steward-watching` label. For each of those, Priya removes the label or comments `@claude stop`.